**Predicting in code whether a posture call gets recorded**

*My wrapper sets `expect_activity` to true when the HTTP status is 200. It calls the Compliance API's Security posture endpoint. Right test?*

Success is not one of the conditions, so the status alone is the wrong test. With a key for the parent organization, or a key for a single organization on Claude Enterprise, a request records one `compliance_api_accessed` activity when all four of these hold:

1. It passes the key check.
2. It passes the scope check (`read:compliance_org_data` or `read:org_audit`).
3. It passes the version check on `anthropic-version`.
4. It has no query parameter.

A request that meets all four and ends in a 504 `timeout_error` is recorded. One that returns 400 because it omitted `anthropic-version` or added a query parameter doesn't meet the conditions.